The monthly API credits offer for the Claude Platform shows up only once you have spent seven days on an eligible plan. Its rollout was also staged over a few days, so some accounts received it later than others. If seven days have passed and the offer is missing, confirm that your plan is Max, Ultra, or Team and that you hold a required role: the subscriber on Max or Ultra, or an Owner or Primary Owner on Team. Contact support if you still think you qualify.